**New to MCP here. I asked a server for its prompts and got a `nextCursor` string back along with them. Am I supposed to decode it into a page number?**

There is nothing in it for you to decode. In Model Context Protocol (MCP) version 2026-07-28, `nextCursor` is an optional string on `ListPromptsResult`, the object a server returns for `prompts/list`. It is an opaque token that marks the pagination position just after the last prompt in the current response. Its presence tells you that further results may be available. Note the word "may": a cursor signals the possibility of more prompts and does not guarantee them. A result carrying one includes a line such as:

```json
"nextCursor": "next-page-cursor"
```